A data-analytics vendor runs its Claude-powered dashboard assistant on several clouds. Some customers have asked to choose who holds their safety data, and an architect wants to know whether the vendor must move all traffic to one place first.

Enterprise Frontier Safeguards (EFS) keeps an eligible customer's safety data in a bucket held by the vendor or that customer. Offering it to customers is in beta on five platforms:

- Claude API
- Amazon Bedrock (bedrock-runtime)
- Claude Platform on AWS
- Claude Models on Google Cloud (Anthropic managed)
- Claude Models on Google Cloud (Google managed)

Amazon Bedrock and the Google managed option each start from their own setup steps. One limit applies: for a company with a Business Associate Agreement (BAA) with Anthropic, EFS is not currently available on Amazon Bedrock or on Claude Models on Google Cloud (Google managed).